**A clear deliverable is enough to propose**

Suppose a contributor to the Model Context Protocol (MCP) project already knows exactly what should be built. The usual path has an interest group frame the problem before a working group solves it, and talking the topic over in such a discussion group is helpful. It is optional, though: with a clear deliverable in hand, the contributor may go straight to proposing an MCP working group.